Overlapping each polling window with its predecessor by a few minutes, or periodically querying an older window again as a reconciliation pass, recovers activities that gap-free windows would miss. Either technique is paired with deduplication on the activity `id`. The problem being solved is late indexing on Claude Platform's Compliance API Activity Feed, where an activity indexed after its window was polled does not show up in subsequent windows.